Storing a file is one outcome, but the best place for it varies. Anthropic's sample "Smart File Storage" skill checks file type and size, then sends large files (over 10MB) to a cloud storage MCP, collaborative docs to a Notion/Docs MCP, code files to a GitHub MCP, and temporary files to local storage, and tells the user the reason for the choice. Clear decision criteria, fallback options and transparency about choices are the techniques behind it. In "The Complete Guide to Building Skills for Claude", this is the fourth pattern, context-aware tool selection.